It is deployment day for a laundromat chain's machine-status assistant. The developer has a finished `main.tf`, has signed in with `ant auth login`, and wants a short sequence that ends with evidence the rollout is stable.

With the Anthropic Terraform provider (beta), which manages Claude Platform resources as code, the sequence is:

```bash
terraform init
terraform plan
terraform apply
terraform plan
```

The `init` step installs the provider from the Terraform Registry. The first plan and the apply deploy the configuration. The last plan is the check, and it should report `No changes`.

If that final plan proposes a change he didn't make, the right response is to report it as a bug in the provider's GitHub issues at https://github.com/anthropics/terraform-provider-anthropic/issues. These commands require Terraform 1.11 or later.